An Anthropic Directory listing with a URL pattern serves an MCP server whose URL varies by tenant, such as `{tenant}.mcp.example.com`, with each user entering their own URL on connection. Claude doesn't transfer files for a listing of this kind. File transfers are otherwise a directory connector feature, offered where available to listings that meet the requirements. Custom connectors, which users or organization Owners add by entering a URL, don't get file transfers either.